Longer responses from Claude Sonnet 3.5, reaching 8,192 tokens, first became available to Claude API developers on July 15, 2024. Access at launch was through a beta header on the request. The header name was `anthropic-beta`, and the value named the model and the release date:

```
anthropic-beta: max-tokens-3-5-sonnet-2024-07-15
```

From August 19, 2024 onward, these outputs no longer needed it.